**`400`, `429`, `500`, and `501` without an OAuth error string at the revocation endpoint**

These statuses can arrive alone from the Claude Platform OAuth (beta) revocation endpoint. The body might not be JSON, and when it is, `error` is an object instead of a string.

| Status | Cause | Action |
| --- | --- | --- |
| `400` | A parameter exceeds its length limit | Fix it; don't retry |
| `429` | Too many failed requests from your IP address | Retry with backoff |
| `500` | Processing failed at `auth.claude.com` | Retry with backoff; contact support or your account team if it persists |
| `501` | Anthropic turned the endpoint off | Don't retry; contact support or your account team |